# SSH sessions in Claude Desktop: the idea and the prerequisites

An SSH session splits the work between two computers. Claude Code runs on a remote machine, for example a dev box or a cloud VM, while you work in Claude Desktop on the computer in front of you. The arrangement serves two purposes: working with code that lives on the other machine, and leaving a task running there after your laptop is closed.

The starting condition is that you can already log in to the remote machine with `ssh` from a terminal on your computer. Beyond that, the machine has to meet several requirements.

**Platform.** Linux, macOS, and Windows are supported, on x86_64 or arm64, provided the machine meets the system requirements. A Windows remote machine behaves differently in some respects, so check those differences before relying on one.

**SSH server and shell.** The SSH server needs SFTP, the file transfer protocol that runs over SSH, turned on. The shell configured for your account must also run commands sent over SSH.

**Home directory.** The first time you connect, Claude Desktop installs Claude Code and a helper program in `~/.claude/remote/`. The home directory therefore needs about 1 GB of free space, and its file system can't be mounted `noexec`, the mount option that stops programs from running.

One group of users takes a different route. When an organization runs Claude Desktop on a third-party provider, such as Amazon Bedrock, SSH sessions are set up by following the separate third-party SSH guide.